Bertrand blocked a delete action on the finance team's plugin, whose connection is named `files`. Soon the design team complained that deleting had stopped working in their plugin too. Its connection is also called `files`.

This is how permissions behave for plugins' remote MCP (Model Context Protocol) servers in Claude Desktop on 3P. The tool permissions `"ask"` and `"blocked"` are set against a server name, and they apply to every plugin's server with that name. Both teams' servers therefore received his rule.

When Bertrand traces where such a value comes from, he has several places to look. It can be set in `orgPluginSettings` or in a `managedMcpServers` entry with `"transport": "policy-only"`. A regular `managedMcpServers` entry can also set `"ask"` and `"blocked"` when it matches a plugin's server by URL or by name.